**Possible outcomes for a request inside a Message Batch**

*What outcomes should my code handle per request in a Claude Message Batch, and do I pay for the ones that don't go through?*

After batch processing ends in the Message Batches API, every Messages request carries exactly one of four result types:

| Result type | Meaning | Billing note |
| --- | --- | --- |
| `succeeded` | The request worked, and the message result is included. | Normal batch usage |
| `errored` | An error occurred and no message was created. | Not billed |
| `canceled` | You canceled the batch before the request reached the model. | Not billed |
| `expired` | The batch hit its 24-hour expiration before the request reached the model. | Not billed |

So you pay nothing for `errored`, `canceled` or `expired` requests, and `succeeded` is the type that gives you a message to read.